To set tool rules for a managed MCP server in the Enterprise Admin Console, an administrator of Claude Desktop on 3P can paste the server's tools under **Tool permissions** in its entry (**Connectors** page under **Desktop 3P**), choose a rule per tool or group, and click **Save changes**. The console shows only the tools present when they were copied, so changed tools need a fresh copy. The list comes from Claude Desktop 20.10192.0 or later: after saving the entry, restarting the app, and signing in if the server needs it, the administrator opens the server's page under **Plugins** and clicks **Copy tools**.